When a Zoom Contact Center native service goes silent, two of the likely culprits involve ordering: SDK init that runs too late, and listeners or delegates attached after service start. A third is the wrong channel item, meaning a mismatch between `entryId` and `apiKey`. The partner-built Zoom plugin for Claude collects these under the symptom "Native Service Not Responding" in its troubleshooting guide "Common Drift and Breaks".